**Stopping one tool error from ending the whole loop**

An error in a fast tool, or a slow job that never launches, shouldn't bring down a loop that manages async tools on the Claude Messages API. If you built on a program from the tutorial "Build an async tool loop", in any of its languages, this protection isn't in place for the tools that you write. Catch the error, keep the loop going, and give Claude an answer to that call in the form of a `failed` result.